Two organization-level prerequisites apply to Linked billing setup (beta, Claude API). First, the person doing the work holds the Admin role in the Claude organization, and that role is needed at every step. Second, the organization pays Anthropic directly for its API usage, by prepaid credits or by invoiced billing. Organizations billed through a cloud marketplace fail the second condition and can't use Linked billing to bill their customers.